A lab assistant app lets a researcher supervise a Claude Fable 5.1 agent as it analyzes experiment files, but the agent rarely says anything until the end. The developer's instinct is to add a long paragraph demanding commentary. A fixed order of checks works better.

First, confirm the client requests progress updates: the model's between-tool notes arrive as `thinking` blocks, empty unless `thinking.display` is `"updates"` (beta, header `thinking-display-updates-2026-08-18`) or `"summarized"`. Second, delete lines written for chattier earlier models, such as "hold all findings for the final response." Third, if this human-in-the-loop work still needs more, add a short system prompt line:

```text
Before you start, say in a line what you're about to do; brief updates while you work help the user follow along. Close with a short recap that stands on its own — what you found, what you did, and what's next — so a reader who only sees the last message has the full picture.
```